**Rationale for discover-brand's raised trust weights**

The ranking reference of the discover-brand skill, part of Tribe AI's Brand Voice plugin for Claude Cowork, gives a reason for each category trust weight that it raises when no AUTHORITATIVE (official, approved) brand documentation exists. For OPERATIONAL material, templates become the primary explicit evidence. For CONVERSATIONAL material, transcripts are the best signal for how the brand actually communicates. CONTEXTUAL material rises because design and competitive context is more valuable without formal docs. STALE material rises because even old docs matter more when nothing current exists.